**Name collisions between a mod and an enabled plugin**

If your Claude Code mod shares its name with another plugin that is enabled, and that other plugin holds the name, Claude Code leaves your hooks module unloaded. Nothing your mod adds will appear in the session. To confirm that a collision is the cause, find the debug-log line for your mod containing `not loaded:` and check whether the reason starts with `another plugin of that name loads first`.